**Capping the total time of a Managed Agents poll loop**

Stopping a hand-written Python poll of Claude Managed Agents session events after a fixed amount of real time takes more than an HTTP timeout, since `timeout=(5, 60)` and `httpx.Timeout(120)` don't cap total call duration. The deadline must be enforced by your own code. Either check the clock in the loop with `time.monotonic()` and exit explicitly when time is up, or wrap the call in `asyncio.wait_for()`.